**Handling an unfinished comparison**

Sometimes the server-side comparison in Claude API cache diagnostics, an opt-in feature on platforms that offer it, is not ready when the response returns. The right reaction is to check again on the following turn. That state arrives as an object with a null reason:

```json
{"cache_miss_reason": null}
```

Keep it apart from the case where the two requests matched up to the last breakpoint, which is reported as `diagnostics: null`. Even that matching case does not prove that the prompt cache was hit.